**Is it safe to assume every Claude SDK helper checks the response against my original `minimum: 100`?**

Not every one; it depends on whether the helper validates responses. In structured outputs, most Claude SDK helpers send a simplified schema: `minimum: 100` is removed, the field becomes a plain integer, and `{minimum: 100}` is added to its description.

The check against the real constraint happens afterward, in your own code. As the last transformation step, the helper validates the response against your original schema and all of its constraints, but that step runs only if the helper is one that validates responses. Confirm this for the helper you use before relying on the limit. The Java SDK is a separate case, since it doesn't transform schemas and its local validation rejects unsupported constraints.